**Middleware, `requestOptions` and `helperHeader(...)` in anthropic-sdk-typescript**

Middleware and request options are where the CLAUDE.md of anthropics/anthropic-sdk-typescript puts cross-cutting behavior. It does not go in `xWithY` method variants. Placed this way, the behavior reaches `create`, `stream` and `toolRunner` alike. Helpers that make requests follow two more conventions: they accept `requestOptions`, and they tag their requests with `helperHeader(...)` from `src/internal/stainless-helper-header.ts`.